**Ambiguous: a workspace shared by people and AI coworkers**

Ambiguous is a plugin in the Claude marketplace, and its listing page has an "Add to Claude" button. The listing calls Ambiguous "the workspace built for human-AI collaboration" and describes a product in which work flows between a team and its agents.

The workspace consists of 17 productivity apps. According to the listing, these were rebuilt from scratch so that work can move from one app to another. Six of them are named: Docs, Mail, Chat, Sheets, CRM (customer relationship management) and Calendar. The listing closes that series with "and more."

The listing's term for an agent that takes part in the workspace is *AI coworker*. Two properties define it. First, every AI coworker has an identity of its own. Second, it does its work inside the same apps as the rest of the team, and on the same data.

People reach an AI coworker in Ambiguous by ordinary workplace means. The listing gives four:

1. Send the AI coworker an email.
2. Message it in chat.
3. Assign it a task.
4. @mention it in a comment, which means addressing it with the @ sign.

Email and chat match two of the named apps, Mail and Chat, so a request to an AI coworker can travel by the same kind of message that teammates send one another.